`enforced_spend_limit_reached`, the error code that marks a monthly spend-cap 429 on the Claude Messages API, is not added by other APIs that return the same 429, such as Claude Managed Agents. On those APIs the `message` is the only thing that distinguishes the spend cap from a rate limit, and code shouldn't match on it. Limit retries after a 429, because a spend-cap failure repeats until access resumes.